AppScreens is a plugin listed in the Claude marketplace. It creates editable screenshots for the App Store and Google Play, starting from real captures of an app. The listing names six areas that it covers: templates, benefit-led copy (text built around what a user gains), visual iteration, localization, validated exports and approved store uploads. Its skills are made by AppScreens.